**A cleanup script meets a credential it can't delete (Claude Tag API)**

A script that removes or edits every credential in a Bundle will fail on any that are read-only. The Claude Tag API, a beta available only to Claude Enterprise organizations, refuses both deletes and updates of those credentials with HTTP `400`. They have to be handled in claude.ai. A script can recognize the case by checking `error.details.error_code` for `credential_read_only`.